Spurious authentication failures in Claude Code background sessions, which are managed from the research-preview agent view, were fixed in v2.1.174. The failures showed this message:

```
Could not resolve authentication method
```

In that version the supervisor, which manages background session processes, started handing its pre-warmed workers a fresh credential snapshot. Background sessions also no longer picked up gateway endpoint variables from the shell that had launched the supervisor, with `ANTHROPIC_BASE_URL` as one example of such a variable.